# Troubleshooting: wrong totals from the Admin Cost API (`cost_report`)

These entries cover Python scripts that read Claude API spending from the `cost_report` endpoint of Anthropic's Admin API. Its response contains a `data` list of time buckets, one per day, and each bucket has a `starting_at` timestamp plus a `results` list of entries with an `amount`.

**The total is 100 times too large.** The script is treating `amount` as dollars. The field is expressed in minor units. Divide by 100 to get US dollars, as the Claude Cookbook's Usage & Cost Admin API example does with `bucket_cost / 100`.

**Adding amounts raises a type error.** An `amount` may arrive as a string. Convert it before summing. The Cookbook's example calls `float(amount)` and substitutes 0 when the conversion fails:

```python
amount = result.get("amount", 0)
if isinstance(amount, str):
    try:
        amount = float(amount)
    except (ValueError, TypeError):
        amount = 0
bucket_cost += amount
```

**A day's cost looks too small.** Check whether the script reads only the first entry of `results`. The day's figure is the sum of `amount` across every result in that bucket, so loop over the whole list.

**Rows are labeled with full timestamps instead of dates.** Slice the timestamp: `bucket["starting_at"][:10]` keeps just the date.

**Priority Tier traffic is absent from the report.** This is expected, and no parameter change will fix it. Priority Tier costs follow a different billing model and never appear in the cost endpoint. The Messages Usage API (`usage_report/messages`) can track how much Priority Tier usage occurred, though it cannot track what that usage cost.